**Comparison: where Claude requests go on each platform**

A network that restricts outgoing traffic has to allow the destination of its Claude requests, and the destination depends on the platform.

| Platform | API requests go to | Anthropic's inbound addresses apply? |
|---|---|---|
| Claude API | `160.79.104.0/23`, `153.61.224.0/22` (IPv4); `2607:6bc0::/48` (IPv6) | Yes |
| Claude Platform on AWS | `aws-external-anthropic.{region}.api.aws` | No |
| Claude Models on Google Cloud (Anthropic managed) | `claude.googleapis.com` | No |

**Claude API.** The three ranges are Anthropic's inbound addresses, the ones your network connects to. They also serve Claude Console and claude.ai, Team and Enterprise plans included.

**Claude Platform on AWS.** Put your workspace's AWS region in place of `{region}`. The hostname resolves to AWS IP address ranges. Traffic toward your systems differs too: OpenTelemetry trace deliveries and some calls originate from addresses that Anthropic doesn't list and that can change.

**Claude Models on Google Cloud (Anthropic managed).** The hostname is Google Cloud's gateway, which accepts the request and passes it on to Anthropic.

**Browser access.** Claude Console and claude.ai pull resources from further hosts that lie outside the inbound ranges. Sign-in is one case: it loads a browser check from hCaptcha and can fail when a filter blocks that check. Adding `hcaptcha.com` and `*.hcaptcha.com` to the allowed destinations lets it load.